The treasurer of a neighborhood gardening club has been asked whether the club can afford a tool for timing its online announcements. The club has very little money, so his first question about any candidate is whether it costs something to use.

For JuzPost - Social Media Scheduler, a plugin in the Claude marketplace, the listing opens with a statement on price: "Free social media scheduler with low-cost paid plans." That wording comes from the plugin's listing, and it makes two claims. The scheduler is offered free, and paid plans also exist, which the listing calls low-cost. The treasurer can report both points to the committee as the listing's description of JuzPost, a tool for scheduling and publishing posts from Claude to platforms such as Facebook and Instagram.